**How do I tell which setting was in conflict when the Claude API returns `storage_changed_concurrently`?**

Read `field` in the error's details. For this beta External Storage error, the details object has the type `BetaStorageChangedConcurrentlyErrorDetails` and holds two properties:

```
error_code: "storage_changed_concurrently"
field: string
```

Here `field` is a string that names the storage setting that changed. The error itself arrives with HTTP status 409 and means that another request changed that setting while yours was running, so yours left it as it is. After checking `field`, read the Workspace and resend the request if you still want the change.